A coding-tutorial site's review page crashes on certain flagged messages because the text field is empty, and sometimes the model name is missing too.

When Anthropic can't return a message's text in a Safety Cases API message read (a request to read a flagged message), `details.content` is `null`, and `details.model` can be `null` as well. The explanation sits in `details.content_unavailable_reason.type`, which takes one of these values:

* `not_captured`: no copy was stored.
* `stored_copy_unavailable`: Anthropic can't return the stored copy.

The page should handle a null in both fields and display the reason type to reviewers. To see what the message said, investigate it with your own logs. Logging message IDs is what lets the tutorial team match the flagged message to its own record.